**"Build an SRE incident response agent with Claude Managed Agents"**

This Claude Cookbook recipe by Gagan Bhat (April 2026) wires Claude into an on-call flow for site reliability engineering (SRE). When an alert fires, the agent reads logs and runbooks and pinpoints the root cause. It then opens a pull request (PR) with a fix. Merging is not automatic: the agent waits for human approval first.